A family office analyst is laying Apple's and Walmart's "Q1" results side by side and notices that the periods don't seem to match. He needs to know which months each label means.

The earnings-analysis skill's workflow, in the earnings-reviewer plugin of Anthropic's anthropics/financial-services repository, gives both calendars. According to it, Apple's fiscal year ends in September, with Q1=Oct-Dec, Q2=Jan-Mar, Q3=Apr-Jun and Q4=Jul-Sep. Walmart's fiscal year ends in January, with Q1=Feb-Apr, Q2=May-Jul, Q3=Aug-Oct and Q4=Nov-Jan.

So Apple's Q1 covers October through December, and Walmart's Q1 covers February through April. Neither matches a calendar-year Q1 of January through March. The workflow includes these patterns because it tells Claude to understand a company's fiscal year after identifying the latest quarter, so that the quarter is interpreted correctly.